**Worked example: two rounds that need a human**

A team runs `/claude-api hillclimb` to raise the eval score of a Claude-powered app, making one change per round and storing each round in a directory such as `v4/`. They have set `approve_each_round`, so every proposal is shown as a diff with a one-line rationale, and the eval waits for a yes.

**Round 4.** The proposal rewrites a section of the system prompt. The user reads the diff and declines, explaining that the section reflects a product decision. The eval does not run. The round is logged as reverted, and the user's reason is written to `change.md`.

**Round 5.** The next proposal modifies a file that is listed in `_state.json.harness_paths`. The loop has been iterating on a temporary copy under `.claude/hillclimb/`, so the diff is taken on the original file and saved as `v5/change.patch`. Each hunk then reads as an edit the user can apply directly to the repository. The same patch is the record of the round and is what the full report viewer shows in its diff drawer.

Because the patch touches a harness path, the next run stops for `--approve-harness`. This stop comes from the path list in `_state.json`, and it means the round cannot be left to run unattended. The user is shown the diff, and the loop waits for their OK before the eval goes ahead.